**Token counts for each step of a request**

A single call to the Claude API's beta Messages endpoint can involve several iterations, for example when server tools cause the model to be called more than once. To see how many tokens each iteration consumed, including its cache activity, read `iterations` inside the response's `usage` object. Check every entry's `type` before interpreting its numbers, because the list can mix `message`, `compaction`, `advisor_message` and `fallback_message` entries. The whole field may also be null.